Avalanche bulletins at a ski resort are rewritten into plain language by a Go service that calls Claude without streaming. When a rewrite is declined, an on-call engineer reruns it by hand against another model.

The Go SDK can do that rerun with its beta client-side refusal fallback middleware, `betafallback.BetaRefusalFallbackMiddleware()`, registered on the client with an ordered list of fallback entries. State is created and passed as follows:

```go
state := &betafallback.BetaFallbackState{}
opt := betafallback.WithBetaFallbackState(state)
```

The service must still check for errors. A non-streaming retry that fails has its error raised to the caller, with one exception. After a 400 error, a retry that carried a credit token (the token attached to a refusal) is first sent one more time without that token.